Cloudinary Asset Management is a listing in the Claude marketplace, found at claude.com/marketplace/plugins/cloudinary-asset-management. The item it presents is the Cloudinary Asset Management MCP Server, a server that supplies a set of named tools for managing Cloudinary assets such as images, videos and files. The page carries an "Add to Claude" link for adding the server to Claude, along with a short description and a list of the server's tools.